**`systemPrompt: { type: "preset", preset: "claude_code" }` (TypeScript)**

The `claude_code` preset, passed through the `systemPrompt` option, makes a `query` call in the TypeScript Claude Agent SDK use Claude Code's system prompt. The value is an object whose `type` is `"preset"` and whose `preset` is `"claude_code"`. It has to be requested explicitly because, since v0.1.0, the SDK falls back to a minimal system prompt when none is specified.

```typescript
import { query } from "@anthropic-ai/claude-agent-sdk";

const presetResult = query({
  prompt: "Hello",
  options: {
    systemPrompt: { type: "preset", preset: "claude_code" }
  }
});
```